Claude Code's coverage under zero data retention (ZDR) comes from one of two separate offerings, chosen by the access method. When Claude Code runs on pay-as-you-go API keys from a Commercial organization, it is covered if that organization has a Legacy ZDR arrangement for the Claude API. When Claude Code is used through Claude Enterprise, a distinct offering applies, called ZDR for Claude Code on Claude Enterprise, provided Anthropic has enabled it for the organization.